# How to tint the title bar of a session window from a mod

A session in the Claude Desktop app's Code tab can be opened in its own window, and a Claude Code colors mod can tint that window's title bar. The color is named `bg-title-bar`.

**Check versions.** The title bar color needs Claude Desktop v19.28495.1 or later. Through a third-party provider, the minimum is v19.56994.1. Colors mods themselves need Claude Code v2.1.324 or later in the Code tab.

**Add the color after building the theme.** `makeColors`, imported from `./make-colors.js`, builds a theme from a few hex colors. Add a six-digit hex `bg-title-bar` to the light and dark colors it returns, directly after the call and ahead of the `session.start` hook that applies the theme. The whole JavaScript `register.js` looks like this:

```javascript
import { makeColors } from './make-colors.js'

const { theme } = makeColors({
  label: 'Paper',
  light: {
    gray: { anchors: { 'surface-0': '#efe6d3', 'text-primary': '#2a241d', 'text-muted': '#6a5f50' } },
  },
  dark: {
    gray: { anchors: { 'surface-0': '#1f1a15', 'text-primary': '#f0e7d7', 'text-muted': '#aca08d' } },
  },
})

Object.assign(theme.inputs.light, { 'bg-title-bar': '#1d5fd1' })
Object.assign(theme.inputs.dark, { 'bg-title-bar': '#7fb0ff' })

export function register(on) {
  on('session.start', async ($, e, next) => {
    await $.theme.set({ colors: theme })
    return next(e)
  })
}
```

**Look at the result.** Start a new local session and open it in its own window. Expect a faint blue, not a solid one: the app uses only a little of the color you supply.

**Know that users can override it.** The **Window options** button in the window's title bar lets a person pick a different color, or no color, in place of the mod's tint.